A law school clinic that maintains no list of active cases cannot get end-of-semester handoff memos built from nothing. Claude is told to report the missing list as a blocker instead of making up cases, because the memos depend on the active case list and the clinic's own data. This limit is part of the `/semester-handoff` skill, found in the legal-clinic plugin of Anthropic's claude-for-legal repository.